**Design note: reference implementations for two internal Claude Code mods**

*Goal.* Our platform group plans two Claude Code mods. A mod is a plugin of JavaScript or TypeScript hooks that run inside Claude Code and can watch, change or take over events such as tool calls. The first mod will enforce a company policy, and the second will add a namespace to the mods API. The mods API is the only way a hook can act outside its own code, for example to draw, start a process or make a network request.

*Where the references live.* Anthropic publishes the code for some built-in mods in the `mods` directory of the anthropics/claude-code repository on GitHub. Each published mod is a complete plugin, so reviewers get the hooks module and the tests together.

*Policy mod: follow `sec-default`.* This mod, shown in `/plugin` as `cc-plugin-sec-default`, guards what an organization manages from the mods that a user installs, and it is the model for a mod that enforces policy. A user can't turn it off; an administrator sets the order in managed settings. Code: https://github.com/anthropics/claude-code/tree/main/mods/sec-default

*Namespace mod: follow `telemetry`.* Shown as `cc-plugin-telemetry`, it sends the analytics records that some mods log, and it runs wherever Claude Code's own analytics are on. Our interest is structural: its code is the pattern for adding a namespace to the mods API. Code: https://github.com/anthropics/claude-code/tree/main/mods/telemetry

*One difference to plan for.* `disableAllHooks`, `--bare` and `--safe-mode` stop installed mods but don't stop built-in ones. Both references are built in, so we shouldn't assume that the mods we write will behave like them under those settings and flags.